When an older Claude model already passes most of a workload's tasks, the saving from upgrading is decided by what each attempt costs. One measured case cut cost per solved task by 78% while the share of tasks solved barely moved, from 91.9% to 92.8%. That case is the SWE-bench Pro subset measured by Anthropic, with Claude Opus 5 at its default `high` effort replaced by Claude Opus 5.5 at its default `medium` effort.